**Troubleshooting: the toolset agent's new home may not support it**

This entry applies to the browser and computer use SDK toolsets, the Python and TypeScript classes that let Claude operate a browser or desktop through a driver you supply. When an agent that was developed on the Claude API is moved elsewhere, check three things in order.

*Is the destination Managed Agents?* The toolsets are not available there. They belong to the Messages API, and every platform that supports them does so through that API, in beta and for select models.

*Is the destination Amazon Bedrock?* Four models from the Claude API list are missing on Bedrock: Claude Fable 5.2, Mythos 5.2, Opus 5.6, and Sonnet 5.6. An agent written against `claude-opus-5-6` needs a different model there. Bedrock's beta covers Claude Opus 5.5, Opus 5, and Opus 4.8, Sonnet 5.5 and Sonnet 5, Haiku 5.5, Fable 5.1 and Fable 5, and Mythos 5.1 and Mythos 5.

*Is the destination Microsoft Foundry?* Find out which hosting option is in use, because Foundry hosted on Azure supports fewer models than Foundry hosted on Anthropic. On the Azure-hosted option, the choices are Claude Haiku 5.5, Sonnet 5, Sonnet 5.5, Sonnet 5.6, Opus 4.8, Opus 5, and Opus 5.5. Opus 5.6 and all Fable and Mythos models are left out.

Claude Sonnet 5.6 shows why each platform needs its own check. It is listed for Azure-hosted Foundry, yet it is absent from Bedrock's list.